Edits made at a downgrade are reported late under preserved thinking on the Claude API, the feature that checks replayed thinking blocks against the earlier conversation. The edits in question are a re-rendered system prompt, a re-rendered tool list and stripped thinking. None of them is reported on the downgraded turn. The report comes only on the next Claude Fable 5.1 turn.